Which tokens are freed after a tool exchange ends on Claude Haiku 4.5, or on another model that strips previous thinking blocks? Only the earlier thinking tokens. Tools, user messages, text responses, the tool use request and the tool result continue to occupy the context window. Claude also writes fresh thinking in the current `assistant` turn, which counts as well. On the Claude API, the event behind both changes is a new `user` turn outside the tool use cycle.